**Q: I edited my page, fetched it again with the Claude API's web fetch tool, and got the old text. Doesn't it always hit the live site?**

No. Web fetch caches results for performance and to avoid redundant requests, so what comes back can lag behind the live URL. The cache is managed automatically, and its behavior may change over time.

For fresh content, set `use_cache` to `false` on the tool. The default is `true`, and the parameter needs `web_fetch_20260309` or later:

```json
{
  "tools": [
    {
      "type": "web_fetch_20260309",
      "name": "web_fetch",
      "use_cache": false
    }
  ]
}
```

Bypassing the cache adds latency, so reserve it for fast-changing sources or users who explicitly ask for fresh content. Microsoft Foundry deployments hosted on Azure support only `web_fetch_20250910`, which has no cache bypass.